`"summarized"` is the value of the thinking display setting that puts a summary of Claude's reasoning into the `thinking_delta` events of a Messages API stream. The timing depends on the model: the summary either streams while Claude thinks or arrives after the reasoning ends. It isn't the default on Claude 4.7 and later models or Claude Mythos Preview, which default to `"omitted"` and send no thinking text.